**The prototype link is about to go out**

Sofia manages a coworking space. Her contractor has put a prototype online that lets Claude book meeting rooms, and it works without a login. She's ready to email the address to members and assumes an obscure link is protection enough.

It isn't. The prototype is a remote MCP (Model Context Protocol) server, a server hosted on the internet that gives Claude tools such as `book_room`. With no sign-in, a remote MCP server accepts requests from anyone who has its URL. Anyone who got hold of the address could book rooms.

Sofia should have the contractor add a sign-in before real users connect. Hiding the server on a private network is no substitute, since chat in the Claude app connects from Anthropic's cloud and needs it reachable over the public internet.